Text pieces alone do not show everything in a streamed Claude API response that involves tools. For access to individual events, the Anthropic Ruby SDK delivers raw events together with its helper events, and a class check through `is_a?` selects the wanted ones. The loop is `stream.each`, run on a new stream created with `tools:`. Here `tools` holds the program's tool definitions.

```ruby
stream = client.messages.stream(
  model: :"claude-opus-5-6",
  max_tokens: 64000,
  tools: tools,
  messages: [{ role: "user", content: "Look up the next train to Leeds" }]
)

stream.each do |event|
  print(event.partial_json) if event.is_a?(Anthropic::Streaming::InputJsonEvent)
end
```